# Worked example: spreadsheet in, chart out

A developer has `sales.xlsx` and wants a chart back. The job uses the Claude API's Python SDK, the Files API for moving files in both directions, and the code execution tool on `claude-opus-5-6`.

Excel workbooks (.xlsx, .xls) are among the uploads that the tool's Python environment can process, as are CSV, JSON, XML, text files (.txt, .md, .py and others) and JPEG, PNG, GIF or WebP images. After the upload, the file's ID goes into a `container_upload` block next to the text instruction, and the request lists the tool.

```python
from pathlib import Path
import anthropic

client = anthropic.Anthropic()

file_object = client.files.upload(file=Path("sales.xlsx"))

response = client.messages.create(
    model="claude-opus-5-6",
    max_tokens=4096,
    messages=[
        {
            "role": "user",
            "content": [
                {
                    "type": "text",
                    "text": "Plot this data with matplotlib, save it as output.png, and copy it into $OUTPUT_DIR",
                },
                {"type": "container_upload", "file_id": file_object.id},
            ],
        }
    ],
    tools=[{"type": "code_execution_20250825", "name": "code_execution"}],
)

file_ids = []
for item in response.content:
    if item.type == "bash_code_execution_tool_result":
        content_item = item.content
        if content_item.type == "bash_code_execution_result":
            for output_block in content_item.content:
                file_ids.append(output_block.file_id)

for file_id in file_ids:
    file_metadata = client.files.retrieve_metadata(file_id)
    file_content = client.files.download(file_id)
    file_content.write_to_file(file_metadata.filename)
    print(f"Downloaded: {file_metadata.filename}")
```

`$OUTPUT_DIR` is the output directory of a Bash call, and a file saved at its top level is reported by ID in the tool result. The first loop digs those IDs out in two checks: the outer block must be a `bash_code_execution_tool_result`, and its content must be a `bash_code_execution_result`. The `file_id` values are read from the entries of that result's `content` list.

The second loop performs the download. The filename comes from the metadata call, the content comes from `client.files.download`, and `write_to_file` puts the chart on local disk under that name.